A real-estate valuation product marks a helper agent "done" only when it hears that the helper's thread has ended. Helpers that completed their comparisons stay marked "working" forever, and closing the whole job produces no such message for the main agent either.

The webhook `session.thread_terminated` in Claude Managed Agents (beta, on the Claude API and Claude Platform on AWS) is narrower than that. It covers child threads only, and fires when a thread is archived or exhausts its retries. A subagent that finishes its work goes `idle`, not `terminated`.

Other threads do terminate in normal operation: an advisor thread once its consultation completes, and a workflow run's threads when the server archives them, by the end of the run. The primary thread's end, including archiving the entire session, appears only as `session.status_terminated`, so the product subscribes to that too.